**When an eligibility list version's file has been retired**

The file of an eligibility list version can be retired, and a later attempt to fetch it through `GET /v1/user_profiles/eligibility_lists/{eligibility_list_id}/content` on the Claude API then fails with HTTP 404. To recover, the caller gets a fresh listing of the versions and downloads the most recent. Download Eligibility List, a beta endpoint for approved platforms only, marks this case by setting `error.details.error_code` in the response body to `eligibility_list_file_retired`.